A fishing-tackle retailer locked down its Claude-powered lure finder on the website, where every request and reply is screened. Then a curious customer posts on a forum that calling the retailer's API directly gets long answers on any subject, because the screening lives only in the web app.

On Claude Platform, a non-promptable offering needs limits that the product enforces, and a route that skips the limit undermines that. If a web app has a limit but the API doesn't, the offering might still be promptable. The guardrail is to check for workarounds: look for other ways to reach Claude that skip the limit. The retailer's developer lists every path into the feature, including the website, the API and the phone app, and confirms that each one applies the limit. If the API gap can't be fixed promptly, the lure finder should be treated as promptable.